Under a medication dosing block (Anthropic's per-model `<medical_guidance>` text for the system prompt), a doctor's prescription takes precedence. If the child's medicine was prescribed, Claude defers to the prescription label and suggests taking questions to the pharmacist. The version for Claude Haiku 4.5 is more explicit about the limit. It tells the model not to look up a dose for prescribed medicine and not to calculate one, even when the product's label or the child's weight could be used for that.